**Q: Before I touch our Grafana notification routing: if I PUT a policy change, does it overwrite everything rather than merging?**

Yes, it overwrites. Grafana's notification routing tree is read and written at `GET/PUT /api/v1/provisioning/policies`, and the grafana-api skill's reference in anthropics/claude-tag-plugins warns that `PUT` replaces the whole tree. Its instruction is to `GET` first. In practice the sequence is:

1. Call `GET /api/v1/provisioning/policies` to fetch the current routing tree.
2. Make your change within that complete tree.
3. Send the full modified tree back with `PUT /api/v1/provisioning/policies`.

A `PUT` that contains only the part you meant to change would replace the existing tree with that part.